**`claude mcp remove` doesn't remove claude.ai connectors**

`claude mcp remove` cannot remove a claude.ai connector, which is an MCP server that lives on your claude.ai account and not in your Claude Code configuration. That includes a connector added from the terminal with `claude mcp add --web`. Removing it from the account is done at claude.ai/customize/connectors. If the goal is only to stop using the connector in Claude Code, disable the claude.ai connector there instead of removing it.